Any setup token issued to you for the correct tunnel has to be revoked once a Claude Enterprise MCP tunnel's domain or ID is fixed, unless that has happened already. The job belongs to someone with the Owner or Primary Owner role, who goes to **Organization settings > Tunnels** in claude.ai, opens the correct tunnel, and finds the tokens under **Setup tokens**. If the install uses Helm, the same step has you delete the Secret named `tunnel-setup`, if one exists.